A contractor writing his first review policy for a client's GitHub repository left out a line that looked optional. He wanted a harmless trial, and a teammate warned him that he was about to do the opposite.

In Claude Approvals, the GitHub check that reports who still has to approve a pull request, the `mode` key in `.claude/approvals.yml` has two values. With `observe`, the check displays what the policy would decide, Claude doesn't approve, and the check normally counts as passing. With `enforce`, the check can block a merge, and Claude can approve where the policy allows it.

The default is `enforce`, so a file without a `mode` line is enforced. For a trial, he has to write the line explicitly:

```yaml
# .claude/approvals.yml
version: 1
mode: observe
```